Validating an investment thesis can require figures from a database, findings from past due diligence reports, and a proprietary IRR (internal rate of return) calculation. Claude can draw on all three within a single analysis, using database queries, vector searches and custom Unity Catalog functions, and it can let the outcome of one query shape the next. These two patterns, multi-source analysis and iterative exploration, are available through Claude's Databricks connectors.